`requests` gives the number of API requests in a row's scope in the response of `GET /v1/organizations/analytics/cost_report`, the legacy cost report for Claude Enterprise plans (scope `read:analytics`). It is null when `group_by` includes `cost_type` or `token_type`, because the count has no per-component attribution; read it from the ungrouped response in that case. For sandbox or code-execution events, the number counts execution spans rather than HTTP requests, and such rows surface with `product: null`.